**I manage a small sales team and spend too long figuring out which deals are slipping. Does Claude have anything built for that?**

Yes. Claude Academy has a sales use case called "Pipeline reviews" that runs in Claude Cowork and is listed at about 10 minutes. Cowork goes through each open opportunity and gives it a score, flags the deals that are at risk along with the reason, and writes a review doc for your weekly pipeline meeting. You get two outputs: a scored sheet with the data and a written review around it. The workflow has five steps: set up your tools and folder, run the prompt, customize the skill, schedule it, and share it with your reps.